A 30-day total can hide a timing gap inside the window. If USD 22,600 comes in and USD 22,000 goes out, the expected net is +USD 600, but if the outflow is a payroll due about two weeks before the receivables clear, the entire USD 22,000 is at risk of going uncovered. These illustrative figures come from the worked example of cash-flow-snapshot, a skill in Anthropic's Small Business plugin.